**Three rounds of "don't use that color" and Claude Sonnet 5 just hands me another stock palette. Should I phrase the complaint more forcefully?**

The trouble is the generic nature of the feedback. Comments like "don't use that color" or "make it clean and minimal" tend to push Claude Sonnet 5 from one fixed palette to a different fixed palette, which is the loop you are stuck in. They generally do not produce real variety.

Two approaches work reliably:

1. **Specify a concrete alternative.** Name the hex colors, typography, corner radius, and layout you want. Claude Sonnet 5 follows explicit specs precisely.
2. **Have the model propose options before building.** Ask for several distinct visual directions, pick one, and have it implement only that one.

The first suits you if a design is already in your head; otherwise, start with the second.